Claude for Apple Watch is the version of Anthropic's Claude app that runs on Apple Watch. Anthropic announced it in the Claude changelog under the headline "Claude is now available on Apple Watch" and summarized it with the line "Talk with Claude from your wrist." The changelog entry lists the product as Claude, the feature as Voice, and the surface as Mobile.